An hour after Mateo restarted his landscaping company's crew-scheduling agent, the dispatchers reported that it had stopped again. No one on the team had clicked anything.

The likely explanation is a Claude Managed Agents risk detection setting called automatic pause. With automatic pause on, the next check can pause an agent again, even one that an administrator has just resumed. Clicking **Resume** and confirming with **Resume agent** is no guarantee that the agent stays active.

A pause stops all of the agent's running sessions, blocks new sessions, and ends the sandboxes of all its sessions, and resuming doesn't restore those sandboxes. Mateo reopens the agent's findings and reviews the step that comes before resuming: apply the fix, and update existing sessions, which keep the tools that they started with.